**Lasting 404 on a Safety Cases API message read: Claude Platform causes**

A 404 that doesn't clear on a message read (a request to read a flagged message) has several possible causes on Claude Platform. They include these:

- The message has expired or is no longer flagged.
- It isn't listed in any of your Safety Cases.
- It was sent with a user profile, and your credential can't read such messages.
- The request's `anthropic-user-profile-id` header doesn't match the message.